Diego's coding assistant makes a second Claude API call to summarize long sessions. He gave that call its own system prompt, "You are a summarizer," and now wonders why it does not reuse the cached conversation that the main chat already sent.

Prompt caching needs the prefix to be identical between requests. The Claude Cookbook recipe "Session memory compaction" (Anthropic Python SDK) therefore has `_create_session_memory` keep the main chat's system prompt and put the summarizing instructions in a trailing user message:

```python
MODEL = "claude-sonnet-4-6"

compaction_messages = [{"role": "user", "content": SESSION_MEMORY_PROMPT}]
response = client.messages.create(
    model=MODEL,
    max_tokens=5000,
    system=self.system_message,  # same as main chat
    messages=add_cache_control(messages) + compaction_messages,
)
```

`SESSION_MEMORY_PROMPT` holds the instructions for writing the summary, called session memory. `add_cache_control` is the recipe's helper that converts messages to list format and places `cache_control` on the last user message. Diego can confirm sharing by checking that `cache_read_input_tokens` on `response.usage` is above zero.